Fatima works in payroll at a company on Claude's Enterprise plan. Her skills list includes a company-wide skill meant for the sales team. She never uses it, and she can't get rid of it completely.

That limit is part of how Claude's Skills directory works. On Team and Enterprise plans, the directory's "Your organization" tab lists skills available to the entire organization, both those that owners provisioned centrally and those that colleagues published. Users can't fully delete these skills from their list.

Only an organization owner can remove such a skill from the directory. If Fatima thinks the sales skill is outdated and shouldn't be offered anymore, her route is to ask an owner of her Claude organization to remove it.